The product lead for a podcast show-notes generator asks for a chart of scores across tuning rounds. The team uses the lite version of the hillclimb eval report, which does not show one, and the developer considers writing a full replacement page with every table rebuilt.

A small supplementary page is the better fit. The hillclimb report builder's `report.html` stays the deliverable, and it is also the page used for the `build-eval` grading sign-off. Custom pages cover things that `report.html` does not show. With the lite report, those include a chart, the diff on the page, or a dashboard.

She builds only the requested chart and links to `report.html` for the rest. By default, such a page is one self-contained `.html` file in the flow directory under its own name, never `report.html`, with the script that builds it beside it. Grading approval still happens on `report.html`.